# Glossary of tool-approval terms for Managed Agents in C#

These entries cover the beta Claude Managed Agents API as it appears in a C# loop that reads a session's events, where `e` is the current event.

**Evaluated permission.** The value that tells the client whether a tool call is paused. Read it with `string? permission = e.EvaluatedPermission?.Raw();`. The value `"ask"` means that the call waits for a decision.

**Paused toolset or MCP call.** A `BetaManagedAgentsAgentToolUseEvent` or `BetaManagedAgentsAgentMcpToolUseEvent` whose permission is `"ask"`. A guarded case picks it out, for example `case BetaManagedAgentsAgentToolUseEvent call when permission == "ask":`. The client replies with a confirmation for `call.ID` and sends nothing else.

**Confirmation.** A `BetaManagedAgentsUserToolConfirmationEventParams`. It identifies the call through `ToolUseID` and sets `Result` to `"allow"` or `"deny"`.

**Custom tool result.** A `BetaManagedAgentsUserCustomToolResultEventParams`. It identifies the call through `CustomToolUseID` and carries `Content` and `IsError`.

**Echo.** The `BetaManagedAgentsUserToolConfirmationEvent` that returns on the stream after the client confirms. It counts only when `ProcessedAt` is set, because a confirmation that is merely queued can still be dropped. A custom tool that the client allowed therefore runs on the processed echo. `Run` below is the client's function that executes the tool and sends its result.

```csharp
case BetaManagedAgentsUserToolConfirmationEvent echo when echo.ProcessedAt != null:
    if (approved.Remove(echo.ToolUseID, out var confirmed) && echo.Result == "allow") await Run(confirmed);
    break;
```

**`approved`.** A `Dictionary<string, BetaManagedAgentsAgentCustomToolUseEvent>`, keyed by call ID. It holds the custom tool calls that the client allowed and whose echo is still outstanding.

**`closed`.** A `HashSet<string>` with the IDs of custom tool calls that already have a result.